**How to set up and maintain a shared CLAUDE.md file**

A CLAUDE.md file records a repository's conventions, environment setup and project-specific behaviors for Claude Code, Anthropic's agentic coding tool. Anthropic's article "How to scale agentic coding across your engineering organization" recommends the following practices for using the file across a team.

1. **Commit it at the repository root.** Once a project-level CLAUDE.md is checked in there, every person working on the project picks up the same configuration and context automatically.

2. **Decide what it covers.** A typical project-level file might describe four things:
   - development environment requirements
   - testing and code standards
   - key architectural patterns
   - current focus areas

3. **Keep it current the way you keep documentation current.** Revise the file when an architectural decision changes or when a new pattern emerges, and put the revision in the pull request that carries the related code changes.

4. **Add it to the onboarding checklist.** New developers should review the project's CLAUDE.md as part of joining, so that they learn the codebase and also learn how Claude Code is used within it.

5. **Check whether branches need their own content.** This step is conditional. Where a project's branches follow significantly different patterns, maintain branch-specific CLAUDE.md content that reflects each context.

Anthropic describes the result as living documentation, which keeps Claude Code aligned with a team's practices as those practices evolve.